**I already run a custom status line in Claude Code. Will footer badges replace it, and which one should I use for linking review IDs?**

You can have both. Footer badges, configured with the `footerLinksRegexes` setting, render alongside a custom status line when one is configured.

They suit different jobs. A status line is the choice for a script-driven row that computes its own content from session data. Footer badges turn IDs from the conversation into links with no script at all: you supply a regex `pattern` and a `url` template, and Claude Code renders a clickable badge when the pattern matches tool results or Claude's replies. For review IDs printed by a project CLI, footer badges are the fit, and your status line can stay as it is.